**Giving a slow application time to load**

After launching a program, Claude may need to do nothing for a while before its next action. It can request a pause measured in seconds, with input such as `{"duration": 5}`, and a single pause cannot exceed 300 seconds. The same ceiling governs keeping a key or combination pressed, where `text` names the key and `duration` gives the time. Within `computer_toolset_20260801`, the computer use toolset on the Claude API, the pause is `wait` and the sustained press is `hold_key`.